Two names in Anthropic's Rust SDK bother a contributor: one method that shipped months ago and one that was merged last week and never released. She also wants to drop an old option. The CLAUDE.md file in anthropic-sdk-rust treats each case differently.

The released method keeps its old name as a deprecated alias when it is renamed or removed, and the deprecation names the replacement. The unreleased method is simply renamed, because a deprecated alias isn't shipped for something that was never released.

Retiring the option ahead of a breaking release takes three steps: keep it working, mark it deprecated the way the language does, and remove it at the next breaking release. Passing the option should fail only if the old behavior can't be honored at all.